**Q: Does the tool search tool let Claude search my documents and cite them?**

No. Despite the similar name, the tool search tool on Claude Platform searches your tool catalog. Claude uses it to find and load only the tool definitions it needs.

For citing material that you retrieved yourself, use search results. These are content blocks that hold your own search results, with a source and a title. Claude can cite them the same way it cites web search results. For example, a product help bot could run its own lookup over help articles, pass the hits to Claude as search result blocks, and get an answer that cites those articles.